# Three Versions of a Skill: Reading history.json as a Timeline

When the skill-creator plugin (from Anthropic's anthropics/claude-plugins-official repository) works in Improve mode, the progression of a skill's versions is tracked in `history.json`, stored at the workspace root. The sample in the plugin's schema reference follows a skill named `pdf` and can be read in order.

**Start.** `started_at` holds `"2026-01-15T10:30:00Z"`, an ISO timestamp marking when improvement began. `skill_name` is `"pdf"`, the skill being improved.

**v0.** The first entry in `iterations` has `parent` set to `null`, an `expectation_pass_rate` of 0.65 and a `grading_result` of "baseline".

**v1.** Derived from v0, this version reaches 0.75 and is marked "won". Its `is_current_best` flag is `false`.

**v2.** With v1 as parent, the pass rate is 0.85 and the result is again "won". The top-level `current_best` field, which gives the version identifier of the best performer, reads `"v2"`.

```json
{
  "version": "v2",
  "parent": "v1",
  "expectation_pass_rate": 0.85,
  "grading_result": "won",
  "is_current_best": true
}
```

Every iteration carries these same five fields. `version` is an identifier in the series v0, v1 and so on. `parent` names the version this one was derived from. `expectation_pass_rate` is the pass rate from grading, and `is_current_best` says whether the entry is the current best version.

The sample uses only two of the possible `grading_result` values. The full set has four: "baseline", "won", "lost" and "tie".